Which number goes in the release announcement? A meeting-minutes generator on Claude has finished a cost-reduction search, and the best score seen in the last round looks excellent. That score came from the split called "test", which chose the winner in each round.

A split whose score picks winners is a selection set, whatever its name. Each choice was made on the data that scored it, so sequential selections overstate the combined win.

The headline comes from confirm runs that were pre-registered, meaning planned before the results were known. The final joint confirm reports against the same adoption gates used during the search: quality band, cost margin and mechanism. The team should expect shrinkage going from train to holdout, so a confirm score below the last round's figure is the anticipated outcome, and it is the one to announce.